Yuki builds a server that asks users to fill in a short form mid-task. She used to debug it by reading the submitted values in Claude Code's logs, but the entries now show only the names of the fields.

Her server uses MCP (Model Context Protocol) elicitation, in which a server requests input. Claude Code 2.1.327 (November 17, 2026) changed MCP server logs to record the mode, action and field names of elicitation requests and hook answers, not their full contents.

The logs still tell Yuki which mode a request used, what action was taken and which fields were involved, including when a hook supplied the answer. The full contents are no longer there. To inspect actual values while debugging, she needs to look at what her own server sends and receives.